**What a client learns after registering a federation issuer**

Who created, last updated or archived a trusted OIDC issuer, and when, is reported in three pairs of fields: `created_at` with `created_by_actor_id`, `updated_at` with `updated_by_actor_id`, and `archived_at` with `archived_by_actor_id`. The same object gives the key-polling state (`poll_status`, `jwks_polling_disabled_at`), the token settings (`check_jti`, `max_jwt_lifetime_seconds`, `jwks`, `issuer_url`), and the identifiers `name`, `type` and `id`. Together these make up the 200 response of the Claude API's Create Federation Issuer method for workload identity federation, `POST /v1/organizations/federation_issuers`.